**Can someone give me a curl command to swap the GitHub token on a Claude agent session?**

*I've got the session ID, the resource ID and a fresh token. I call Anthropic's API directly.*

Call Update Session Resource, a Managed Agents beta endpoint of the Claude API:

```bash
curl https://api.anthropic.com/v1/sessions/$SESSION_ID/resources/$RESOURCE_ID \
    -H 'Content-Type: application/json' \
    -H 'anthropic-version: 2026-10-21' \
    -H 'anthropic-beta: managed-agents-2026-04-01' \
    -H "Authorization: Bearer $ANTHROPIC_API_KEY" \
    -d '{
          "authorization_token": "ghp_exampletoken"
        }'
```

Two credentials are involved. Your Anthropic API key goes in the `Authorization: Bearer` header, and the new repository token replaces `ghp_exampletoken` in the body, where it must be 1 to 4096 characters. The endpoint's method is POST. Currently only `github_repository` resources support token rotation, so `$RESOURCE_ID` should point to one of those.